Verified current research is the required origin of every test, factor and carve-out used when deciding whether a proposed worker is an employee, independent contractor, temp or vendor. No jurisdiction's law is supplied by the skill itself. This rule is set by the `worker-classification` skill, which Anthropic publishes in the employment-legal plugin of its claude-for-legal repository on GitHub.